**Check before recording, start audio before subscribing**

Two orderings appear in the Zoom plugin's navigation example for the Zoom Video SDK for Linux. To get raw audio callbacks, it calls `audio->startAudio()` on the audio helper, followed by `audio->subscribe()`. To begin a cloud recording, it first confirms permission through the recording helper `rec`, comparing the result against `ZoomVideoSDKErrors_Success`. The method that performs this check is `canStartRecording()`.

```cpp
if (rec->canStartRecording() == ZoomVideoSDKErrors_Success) {
    rec->startCloudRecording();
}
```